**Q: How do I tell which person a spend limit row belongs to? I'd love a name and email for my report.**

Look at the row's `actor` object. In a List Effective Spend Limits response from the Claude API (`GET /v1/organizations/spend_limits/effective`, Claude Enterprise organizations only), a member appears with `"type": "user_actor"` and four more fields:

```json
"actor": {
  "deleted": true,
  "email_address": "email_address",
  "name": "name",
  "type": "user_actor",
  "user_id": "user_01WxYzAbCdEfGhJkMnPqRsTu"
}
```

`user_id` is the user's tagged ID. The name and email shown are placeholders: both are null when the account is unavailable or has been deleted, and `name` is also null if none is set. `deleted` is true only for deleted accounts. Check `type` first, since an actor can instead be a `scoped_api_key_actor`.